The term classifier refusal describes a request on Claude Platform that a safety classifier has declined. Such classifiers exist on some Claude models, not on all of them. The refusal is delivered as a normal response and is not an API error, so the call does not fail in the way that error-handling code would detect.